**Section-based chunking**

Section-based chunking splits a document at its sections, for example at markdown `##` headers, to create the pieces that a RAG (Retrieval Augmented Generation) pipeline retrieves. The Claude Academy course "Claude with Amazon Bedrock" reports excellent results from it when documents are structured. For well-structured internal documents in particular, it can provide superior results compared with other chunking methods.